Knowing a Claude model's name is not enough to tell whether it can invoke your tools from a script in a code execution container. Some models lack the ability: Claude Haiku 4.5 accepts `code_execution_20260120` and later tool versions yet doesn't support it. Others have it on certain platforms only, such as Claude Mythos 5.2, which Claude Platform on AWS does not list. To confirm programmatic tool calling, look up the model under the platform in use: the Claude API, Claude Platform on AWS, Claude Models on Google Cloud (Anthropic managed), or Microsoft Foundry (hosted on Anthropic).